A job board uses Claude to order applicants' résumés by fit. Its developer tried holding back half of the eval cases, but the ordering score fell apart, since it compares cases with one another and many pairs now sat on opposite sides.

For this situation, the `/claude-api hillclimb` workflow in Claude's `claude-api` skill says not to split at all. The rule covers cross-case metrics such as pairwise ordering or ranking, which fragment inside a slice, and it also covers small eval sets. He scores the whole set every round and leans on reps, meaning repeated runs of each prompt, to tighten the noise. The analyzer, the step that reads transcripts and proposes changes, looks at a few targeted failure transcripts instead of a fixed slice. With nothing held out, the report labels per-round scores as directional.